**Briefing: The Forecast Step of close-month**

**Subject.** Step 2 of close-month, a skill in Anthropic's small-business plugin, runs the cash-flow-snapshot skill after month-end-prep has closed the books in Step 1.

**Precondition.** A hard gate stands in front of this step: Claude is told not to begin until the owner has signed off on the close. Where flagged items are still unresolved, Claude names them and asks whether to go ahead regardless. In the skill's words, "A forecast built on eleven uncategorized transactions is a forecast built on a guess."

**Inputs and outputs.** The reconciled month is the historical base. It supplies actual accounts receivable (AR) collection timing, actual fixed costs as coded, and actual settlement lag. The result is a 30/60/90-day forecast with confidence bands and named risks. The step is read-only, so it carries no approval gate of its own.

**Limit.** The forecast may cite the closed books but may not change them. Step 1 owns the numbers, and nothing afterward recategorizes a transaction or restates revenue.

**Required explanation.** Raw books would pass every miscoded expense and unmatched settlement into the projection, whereas closed books give real payment timing and a correct fixed-cost floor. Claude is told to say so in the output. The skill's sample line reads: "This forecast is built on April's closed books, so the collection timing and cost floor reflect reconciled numbers — not the raw register."

**Changes to report.** When the close turned up something that moves the forecast, such as a removed duplicate vendor charge or a settlement finally matched, Claude is told to call out the delta against last month's forecast.